Reviewing eval failures for a Claude-powered chart-reading tool is slow: the developer hunts for each input chart in a separate folder and checks a spreadsheet to learn which data batch it came from. The hill-climbing workflow in the Claude API skill (`/claude-api hillclimb`) lets both travel with the result. A row in `results.jsonl`, one per case per repeated run, can carry two optional keys. `attachments` is a list of `{kind: "image"|"file"|"url", ref, alt?}` items shown alongside the prompt, and `meta` is an arbitrary dict surfaced in the transcript header:

```json
{ "prompt_id": "case_3",
  "attachments": [{"kind": "image", "ref": "baseline/inputs/case_3.png", "alt": "sales bar chart"}],
  "meta": {"batch": "spring"} }
```

Each `ref` stays relative to the flow root. The full report viewer renders attachments; the lite report doesn't, so the files are then opened directly.